**I assumed Claude searches every chat I've ever had, all in one pool. Is that how it works when I have several projects?**

No, the search has boundaries. Claude's chat search, the paid-plan feature (Pro, Max, Ultra, Team, and Enterprise) that finds information in your previous conversations, works within two scopes. One is all of your chats outside of projects. The other is the conversations of an individual project, where a search is limited to that specific project. If you have a "Website redesign" project and a "Thesis" project, a search in the first doesn't reach the conversations of the second.

Claude is also designed not to search chats in which it has used your linked accounts in Personal Finance.